Sam writes automated tests for an internal dashboard whose header shows the Anthropic organization behind the configured API key. The tests must run offline, so he needs a realistic fake reply. His first attempt used field names that he guessed.

The dashboard gets its data from the Claude API's Get Current Organization endpoint, `GET /v1/organizations/me`, which is documented in the beta section of the API reference and returns a `BetaOrganization` object. Its example 200 response contains three fields, `id`, `name` and `type`:

```json
{
  "id": "12345678-1234-5678-1234-567812345678",
  "name": "Organization Name",
  "type": "organization"
}
```

Sam saves this JSON as his test fixture. One test checks that the dashboard header displays the `name` value, `Organization Name`. Another checks that the parser reads `id` and sees `type` set to `organization`.